**Q: I attach receipts to my expenses inside Zoho Books. My understanding is that the Small Business plugin's month-end close looks there before it asks me for anything. True?**

True. The month-end-prep skill in Anthropic's Small Business plugin relies on `has_attachment`, a field on Zoho Books invoices and expenses that says whether a file is attached. For documents above the skill's attention threshold, Claude is told to read that field first. A value of `true` is reported as "receipt on file (Zoho Books)". A value of `false` sends Claude to the folder scan next, and asking the owner is the step after that.